**Retirement notice for my agent's model: is changing the ID the whole fix?**

*We pin an agent version when creating Claude Managed Agents sessions. I plan to edit the model ID and call it done.*

Two more things belong in the plan. First, an update to a new model replaces the whole `model` value in Claude Managed Agents (beta), so resend the settings you want to keep, such as `effort`, `speed` and `inference_geo`. Retrieve the agent to see its current values.

Second, the update creates a new agent version, so change your pin to that version. Sessions created with the old version return a 400 error once its model is retired. The same steps apply when the retiring model belongs to the advisor, the second model that the agent consults.